**Work log: preparing a trial MCP tunnel release with programmatic access**

These notes cover a trial of MCP tunnels on Claude Platform (research preview), using Anthropic's Helm chart with release name and namespace both set to `mcp-tunnel`. Programmatic access means that the chart's setup component authenticates to the Tunnels API through Workload Identity Federation.

**09:10.** We had no MCP server ready, so I applied the optional sample to the `mcp-tunnel` namespace. It has three objects: ConfigMap `hello-mcp-src` containing `hello_server.py`, Deployment `hello-mcp` on `python:3.13-slim` running `pip install --quiet mcp && python /app/hello_server.py`, and Service `hello-mcp` on port 9000.

**09:40.** Identity came next. I registered the cluster's OIDC issuer and created a federation rule scoped to `workspace:manage_tunnels`. The setup component has its own ServiceAccount in the release namespace, `mcp-tunnel-setup` for this release, so the subject is `system:serviceaccount:mcp-tunnel:mcp-tunnel-setup`. That name derives from Helm's `fullname` convention; a different release name would have required checking it with `helm template` first.

**10:05.** I pulled the defaults:

```bash
helm show values \
  oci://us-docker.pkg.dev/anthropic-public-registry/charts/mcp-tunnel \
  --version 2.1.0 > values.yaml
```

**10:20.** My edits to `values.yaml`, with placeholders in place of the real IDs:

```yaml
api:
  wif:
    federationRuleId: "fdrl_..."
    organizationId: "00000000-0000-0000-0000-000000000000"
gateway:
  config:
    routes:
      echo: http://hello-mcp:9000
```

`federationRuleId` is the rule from 09:40, and `organizationId` is the organization's UUID. I left `workspaceId` commented out. It applies when the tunnel is in a non-default workspace and the rule's service account is a member there.

**10:45.** I rendered the chart and sent the manifests through our usual vetting. The install waits for that review.